A film post-production studio wants a weekly list of the commands that its render-report agent attempted and the server stopped as dangerous. So far an assistant editor skims transcripts for alarming shell lines.

Claude Managed Agents labels these calls. Under the `auto` permission policy, where the server evaluates every call, a nested type of `"deny"` with `reason_code: "high_risk"` means that the server judged the call high-risk and refused it:

```json
{
  "type": "agent.tool_use",
  "name": "bash",
  "input": { "command": "rm -rf /workspace/reports" },
  "evaluated_permission": "deny",
  "evaluation": {
    "type": "auto",
    "evaluated_permission": { "type": "deny", "reason_code": "high_risk" }
  }
}
```

Filtering events on that code and printing `name` and `input` produces the list. In such a case the tool does not run, the agent receives an error tool result, the session keeps running, and the client cannot override the denial.